After an ambiguous listing gets different outcomes on repeat runs, a marketplace developer named Kwame starts drafting a special-case exception in the decision code.

The Claude Cookbook guide "Content policy enforcement with Claude" points to a different fix. In its pipeline, Claude extracts typed fields according to a schema whose field descriptions double as extraction instructions, and a deterministic engine applies the compiled rules. When a borderline case wobbles, Kwame leaves the rules and the engine untouched, sharpens the description of the field that is being judged inconsistently, and re-runs the evaluation against the labeled samples. Setting `RUN_FULL_EVAL=1` makes the Python notebook run all samples instead of 2 per domain. The change stays narrow and measurable: one field, one description, one number in the results table.